Adverse event data from the FDA, in the form of FAERS and MAUDE, appears on one Claude Marketplace listing among the extra databases for Enterprise accounts. Clinical study reports from Health Canada, labelled PRCI, are in the same Enterprise group. The listing belongs to Rhizome AI, whose main dataset list names other FDA and Health Canada material, such as approvals and guidance.